`access_policies`, the Claude Office add-in's JSON array of allow/deny statements, is set either in the manifest or through the bootstrap endpoint, which serves per-user configuration. There are two reasons it does not go in an Entra extension attribute. It is not among the eight keys that Anthropic's Entra app carries as extension attributes, and a policy of more than one statement soon outgrows an attribute's 256-character cap anyway.